# Questions and Answers: Telling Variants Apart in the Beta Messages API

Several objects in the Claude Platform's beta Messages API are marked by a fixed string, and several types are unions of two or more objects.

**Which field identifies a memory tool command?**
The field is `command`. `BetaMemoryTool20250818Command` unites six command objects, whose `command` values are `"create"`, `"delete"`, `"insert"`, `"rename"`, `"str_replace"` and `"view"`.

**What marks a JSON output format?**
A `BetaJSONOutputFormat` object has `type` set to `"json_schema"`. Its other field, `schema`, is a `map[unknown]` that holds the JSON schema of the format.

**What can the content of an MCP tool result be?**
`BetaMCPToolResultContent` has two variants, `BetaTextBlock` and `BetaMCPToolResultImageBlock`. The second is an image returned by an MCP tool.

**Does every image an MCP tool returns appear as an image block?**
Not necessarily. An image can be left out, and in that case a `text` block takes its place.

**How is such an image sent back later?**
It goes in a `BetaMCPToolResultImageBlockParam`, which is defined as an image from an MCP tool's result sent back from an earlier response. This object is one of the two members of `BetaMCPToolResultContentParam`, alongside `BetaTextBlockParam`, and its `type` is `"image"`.

**What else does the image param contain?**
Its `source` field is a `BetaBase64ImageSource`, which gives the image's media type and base64 data. Its `transformations` field is optional and may be null. When given as a `BetaImageTransformationsParam`, it configures what the server applies to the image before the model observes it. An empty `BetaImageTransformationsParam` object is equivalent to omitting the field.